**Q: What's the right channel for telling Anthropic that something in `ClaudeForFoundationModels` misbehaves? I'm happy to contribute code if that speeds things up.**

Open a GitHub issue. Bug reports for Claude for Foundation Models, the Swift package that makes Claude available in Apple's Foundation Models framework, are welcome in the issue tracker at https://github.com/anthropics/ClaudeForFoundationModels. Contributing code isn't an option for now: the repository is not accepting pull requests from external contributors during the beta period. Put your effort into the issue instead of a patch submission. The repository also contains the package's source and a runnable example, which you can use to narrow down the behavior before you describe it in your report.